Operators of the Claude Tag gateway sample from anthropics/claude-tag-wif-gateway-sample should check their issuer settings, `CLAUDE_TAG_ISSUERS` and `CLAUDE_TAG_ISSUER`, for one outdated value. An issuer that once produced Claude Tag tokens has been retired, so neither its discovery document nor its signing keys are published anymore. If it appears in either variable, remove it and then restart the gateway. Tokens from the current issuer are unaffected. The retired address is `https://identity.anthropic.com/claude-tag`.